Not every delta in a Claude API stream is text, since tool input also arrives in deltas, so a PHP loop tests types at two levels before it echoes `$event->delta->text`. With the Anthropic PHP SDK the outer test is `$event instanceof RawContentBlockDeltaEvent`, and the inner test is `$event->delta instanceof TextDelta`. Those names apply to `$client->messages`. When the stream comes from `$client->beta->messages`, the two tests name the event and delta classes that carry a `Beta` prefix and live in `Anthropic\Beta\Messages`.